Compliance API scopes and the `read:analytics` scope each have a prerequisite when you put them on an Enterprise Admin API key in a Claude Enterprise organization. For Compliance API scopes, enable the Compliance API first. For `read:analytics`, first get access to the Claude Enterprise Analytics API. Both steps belong before key creation, and each applies only if the key needs the matching scope.